**Do keys stored in a vault count for the cleanup?**

*I'm new to Claude Managed Agents and was handed the job of clearing leftover Claude API keys from our `limited` cloud sandbox setup. A couple of them aren't in files or repos at all. They're saved in a vault. Can I skip those?*

Include them. In Claude Managed Agents (beta), a vault holds credentials for sessions, but saving a Claude API key there doesn't exempt it from this cleanup. After the main migration of Claude API calls out of `limited` cloud sandboxes, keys from the session's organization (the one running the session) and from trusted organizations (those you allowed to have working credentials in your sandboxes) should be removed, vaulted or not. Move the remaining calls that use each key out of the sandbox, then remove the key.